`Set-Content -NoNewline -Encoding ascii -Path <file>` is the PowerShell command that writes the files for the MCP tunnels quickstart (Claude Platform, research preview) on Windows. Here-strings are piped into it. The proxy configuration uses the double-quoted form `@"..."@` and contains `$env:TUNNEL_DOMAIN`, while `docker-compose.yaml` uses the single-quoted form `@'...'@`.

```powershell
@"
listen_addr: ":8080"
tunnel_domain: $env:TUNNEL_DOMAIN
tls:
  cert_file: /data/tls.crt
  key_file: /data/tls.key
routes:
  echo: http://hello-mcp:9000
"@ | Set-Content -NoNewline -Encoding ascii -Path config/mcp-proxy.yaml
```